An FAQ drafted by a developer at a toy manufacturer tells staff, "Whatever you type into Claude goes under our key." A colleague asks whether that includes the box for finding a project by name.

It doesn't always. On Claude Enterprise with customer-managed encryption keys (CMEK), which encrypt data under the organization's own key, some searches send the typed terms in the request URL, so the terms might be recorded in logs outside that key. These include search boxes that look up items such as projects, artifacts, or members by name, on the web and in the apps. Chat search does the same in Claude for iOS earlier than 1.260916 and Claude for Android earlier than 1.261123; updating those apps keeps chat search terms out of the URL.

The FAQ needs one more caveat: Anthropic can preserve specific records under its own key in three narrow cases.